`client.beta.sessions.events.send` in the Anthropic Python SDK delivers events to a Claude Managed Agents session, which is a beta feature. It takes the session ID, an `events` list and `betas`. A user's message is an event of type `user.message` whose `content` holds `text` blocks. Here `session` is the object returned by `client.beta.sessions.create`.

```python
BETAS = ["managed-agents-2026-04-01"]

client.beta.sessions.events.send(
    session.id,
    events=[
        {
            "type": "user.message",
            "content": [{"type": "text", "text": "What skills are available to you in this repo?"}],
        }
    ],
    betas=BETAS,
)
```